Adaptive thinking with a summarized display makes Claude's reasoning between tool calls readable on the Messages API. That reasoning is called interleaved thinking. In the Anthropic Python SDK, pass this argument to `client.messages.create` for a model such as `claude-opus-5-6`:

```python
thinking={"type": "adaptive", "display": "summarized"}
```

Then read the thinking blocks in every response of the tool loop, not only the first one. A request that hands back a tool result can get a response that opens with thinking about that result.